Minutes after submitting 20,000 quiz questions to Claude for background processing, a developer at a trivia app spots a mistake: the prompt template asks for the wrong difficulty level. Closing the terminal seems like a poor way to call off work that has already been handed over.

Claude's Message Batches API has a cancel call for this. In the TypeScript SDK it takes the `id` of the batch object returned at creation:

```typescript
const cancelled = await client.messages.batches.cancel(messageBatch.id);
console.log(`Status: ${cancelled.processing_status}`); // "canceling"
```

The call returns the batch with `processing_status` set to `"canceling"`. Code that compares against this string should copy it exactly, since it differs from `canceled`, which is a value of `result.result.type` on individual results. After correcting the template, the developer submits a new batch with `client.messages.batches.create`.